**Exit-ticket sort buckets in `k12-lesson-plan-creation`**

The sort buckets in Anthropic's `k12-lesson-plan-creation` skill are three categories for math exit-ticket responses: *Got it*, *Almost there* and *Needs re-teaching*. Each bucket comes with explicit criteria describing what a response in it contains, for example "Got it: correct equation with the unknown where it lives in the story". All three criteria appear in the lesson plan and are never truncated to labels. They take the form of a `cards` block placed after the exit ticket is pulled in.